Marine surveyors upload hull measurements to a web service that returns a formatted report. The backend calls the Claude API, and the report helper begins by downloading a PDF library. That first step never succeeds.

The helper is part of an Agent Skill, a directory of instructions (`SKILL.md`) and scripts that Claude runs in a code execution environment. On the Claude API, that environment has no network access and no runtime package installation, so the download cannot work there.

The fix has two parts. First, the developer lists each required package in `SKILL.md`, which makes the dependencies explicit. Second, the developer checks every listed package against the code execution tool documentation to confirm that it is available. A package that isn't available can't be added while the Skill runs through the Claude API.